**Q: What happens to punctuation in a memory store's name? Ours is "Team / Backend Notes", and I'm wondering whether Claude Managed Agents turns the slash into nested folders.**

No nesting. Each attached memory store (beta) gets one directory under `/mnt/memory/`, named with a filesystem-safe slug: the display name is lowercased and every run of non-alphanumeric characters collapses into a single hyphen. Your " / " is one run, so you get `/mnt/memory/team-backend-notes/`, just as "Demo Memory" becomes `/mnt/memory/demo-memory/`. The exact value is in `mount_path` on the session's memory-store resource, so read it from there.

The parent `/mnt/memory/` is mounted read-only, which means writes there that fall outside a store's mount path fail. Amazon Bedrock uses service-run memory tools rather than a mounted directory.